# How to tally Security posture results in the shell with jq

The Compliance API's Security posture response lists an organization's controls, each with a `rating` and a `status`, but includes no score or counts. These steps produce the two figures in the Security posture page's summary line.

**1. Save one response.**

```bash
curl --fail-with-body -sS \
  "https://api.anthropic.com/v1/compliance/organizations/$ORG_ID/security_posture" \
  -H "x-api-key: $ANTHROPIC_COMPLIANCE_ACCESS_KEY" \
  -H "anthropic-version: 2026-10-21" > posture.json
```

**2. Count passed controls and the total.**

```bash
jq '{
  passed: ([.controls[] | select(.rating == "passed")] | length),
  total: ([.controls[]
    | select(.rating == "passed" or .rating == "failed" or .rating == "not_attested")
    | select(.status != "attestation_not_enabled")] | length)
}' posture.json
```

The second filter matters because `attestation_not_enabled` entries are rated `not_attested`, while the page shows them as Descriptive and leaves them uncounted. Entries rated `descriptive` fall out of both figures through the rating filters.

**3. List entries that deserve a closer look.**

```bash
jq -r '.controls[]
  | select(.status == "not_evaluated"
      or .status == "failed_check_accepted_risk"
      or .status == "attested_accepted_risk")
  | "\(.id) \(.status)"' posture.json
```

A `not_evaluated` control could not be read, and its `descriptive` rating hides that. The two accepted-risk statuses are rated `passed`, so step 2 already includes them among the passes.

**4. Expect the failed side to differ from the page.** When an automatic control's check fails and a Completed attestation is in effect, the page says Passed while the response says `failed`. Your passed figure can therefore be lower than the page's, and a count of `failed` higher. Controls attested as Failed (`control_failed`) carry the `failed` rating as well.